Kenji is a freelance IT consultant helping a chain of food trucks connect its sales system to Claude. Before he recommends anything, his client asks a precise question: which named functions come with the connection, and how many are there? The trucks use Square.

The answer is on the page for the Square plugin in the Claude marketplace, at claude.com/marketplace/plugins/square. Under the heading "Tools", it lists three names:

```
get_service_info
get_type_info
make_api_request
```

Kenji can therefore report that the Square plugin lists three tools: `get_service_info`, `get_type_info`, and `make_api_request`. The same listing describes the plugin's purpose as searching and managing transaction, merchant, and payment data, so he copies both the tool names and that description into his notes for the client.